A climbing gym's route-rotation planner, written in C#, is getting its approval screen. The developer wants a trigger for showing each prompt that won't fire too early and have the staff member's answer rejected.

Claude Managed Agents (beta) offers one on the tool call's own event. Watch the primary stream at `/v1/sessions/{session_id}/events/stream`, and when a subagent's call arrives with `evaluated_permission` equal to `ask`, answer it by posting `user.tool_confirmation` with the call's `tool_use_id`. In C# and Go the property is `EvaluatedPermission`; Java and PHP spell it `evaluatedPermission`.

The alternative trigger, the ID list in `stop_reason.event_ids` of a `session.thread_status_idle` event, is riskier. That idle event can arrive before the calls it lists, and a confirmation for a call whose event hasn't arrived yet can return a 400 error. Answering on the call's own event avoids that error.